**Does calling delete do anything useful on a Claude Files API file that has an expiry set, or one that's already expired?**

It helps in both cases. Before the scheduled expiration, `DELETE /v1/files/{file_id}` removes the file early. After expiration, the same call removes the leftover metadata immediately, instead of leaving it readable until the 30-day window ends.

Deletion cannot be undone, and deleted files cannot be recovered. The file becomes inaccessible through the API shortly after you delete it, although it may persist in active Messages API calls and their associated tool uses. Files that users delete are deleted in accordance with Anthropic's data retention policy.